**Deleted a vault credential on self-hosted Claude Managed Agents. Request succeeded. Secret is still sitting in our secret manager. Bug?**

No, this case is expected. With the optional secret manager feature, the server stores the secrets of new vault credentials in your own secret manager rather than in its database. When you archive or delete a credential and the deletion in the secret manager fails, the API request still succeeds, so the response doesn't tell you that the secret remains.

To clean up:

1. Search the server's log for a failed removal that carries the credential's ID.
2. Delete that secret from the secret manager yourself.

Apply the same check after archive requests, since they report success in the same way.